The `starting_at` parameter of the Claude Code Analytics API takes a date in YYYY-MM-DD format and represents UTC midnight for that day. All dates in the API are in UTC. The parameter is required, and the response holds metrics for that single day only. This request URL asks for September 8, 2025, in UTC:

```
https://api.anthropic.com/v1/organizations/usage_report/claude_code?starting_at=2025-09-08
```